**Finding which thread waited on an MCP elicitation answer**

To learn which thread was waiting when a person's answer to an MCP server request came in, look in the primary thread's stream of the Claude Managed Agents session on Amazon Bedrock (beta). The `user.mcp_elicitation_response` event is there, and its `session_thread_id` names the child thread that waited. A null value has two possible explanations: the call came from the primary thread, or the event is the copy in a send-events response for an answer the service did not apply.